**How to transcribe handwritten notes with Claude in Python**

These steps follow the Claude Cookbook document transcription notebook (published March 3, 2024), which uses the Anthropic Python SDK and `claude-opus-5-5`.

1. Install the packages in your notebook, then create the client and set the model name.

```python
%pip install anthropic IPython

import base64
from anthropic import Anthropic

client = Anthropic()
MODEL_NAME = "claude-opus-5-5"
```

2. Convert the local image to base64, an encoding that represents binary data as text. Open the file in binary mode (`"rb"`), encode its bytes, and decode the result to a UTF-8 string.

```python
with open("notes.png", "rb") as image_file:
    base64_string = base64.b64encode(image_file.read()).decode("utf-8")
```

3. Build a user message whose `content` is a list of two blocks. The image block carries the encoded picture and the text block carries your instruction. The notebook places the image first.

```python
message_list = [
    {
        "role": "user",
        "content": [
            {
                "type": "image",
                "source": {"type": "base64", "media_type": "image/png", "data": base64_string},
            },
            {"type": "text", "text": "Transcribe this text. Only output the text and nothing else."},
        ],
    }
]
```

4. Send the request with `max_tokens=2048`, as the notebook does, and print the text blocks.

```python
response = client.messages.create(model=MODEL_NAME, max_tokens=2048, messages=message_list)
print("".join(block.text for block in response.content if block.type == "text"))
```

The notebook ran this same prompt on an image of handwritten school notes. Its recorded `claude-opus-5-5` output was plain text that kept the notes' numbered lists and line breaks, opening with "Levels of Cellular Organization" and then "1) Cells group together to make tissue."